The lead of a team building a math tutoring app wants more than a patch. If the app's code has been invalidating Claude's earlier reasoning mid-lesson, he wants a written account of what was wrong, what changed, and whether the numbers improved.

The `claude-api` skill in Claude Code provides that through `/claude-api preserved-thinking-migration`. It targets preserved thinking on the Claude API, where a `thinking` block stays valid only while the `system` prompt, `tools`, and earlier messages are unchanged. The run has five steps:

1. **Scope** checks whether the integration is affected.
2. **Find** lists where the code edits the history.
3. **Measure** reports which conversations lose `thinking` blocks.
4. **Fix** replaces each edit and measures again.
5. **Report** summarizes the work.

Report is the account the lead asked for. It names each cause, describes the change made for that cause, and gives the counts from before and after.